**Q: Can selecting Full content on a trace destination override a HIPAA or FERPA data-handling restriction with Anthropic?**

No. When an organization has either restriction with Anthropic, its Claude API OpenTelemetry destinations export only metadata regardless of their content mode. Full content, the mode that normally adds model prompts and responses to spans, has no effect there.

Those destinations also leave out three more items:

- `user.id`
- the `custom_id` of batch requests
- refusal categories

The restriction covers destinations only. Spans that the Anthropic SDK emits from your application aren't affected, so an SDK client's content mode (`metadata_only` or `content`) still decides whether its spans include prompts and responses.